**Q: I assumed the heading, body and summary each get their own vector, and that Claude does the embedding. Is that how the Cookbook's summary-indexed database works?**

Neither assumption holds. In the Claude Cookbook retrieval augmented generation guide (July 2, 2024), the summary-indexed vector database joins each chunk's heading, original text and Claude-generated summary into a single text, then embeds that text with the Voyage AI API. Claude writes the summaries; Voyage AI produces the embeddings. The Python that builds the combined text:

```python
texts = [
    f"{item['chunk_heading']}\n\n{item['text']}\n\n{item['summary']}" for item in data
]
```

These texts are embedded with the `voyage-2` model in batches of 128. The database stores the embeddings alongside the full metadata for each chunk, summaries included, so a search result carries the entire record.